A Claude Code session running in VS Code can be picked up from a browser or phone once it is bridged to claude.ai/code, and the command that does this, `/remote-control`, came to VS Code in version 2.1.79. For users who authenticate through the Anthropic Console with API billing, the 2.1.79 release also gave the login command a new flag, so they run `claude auth login --console`.